Before letting Claude run slicing utilities for a 3D-printing shop's order system, the owner's developer searched the request options for a switch that would put those commands in a safe, throwaway machine on Anthropic's side.

Anthropic hosts no sandbox for client-side tools on the Claude API. The bash tool (`bash_20250124`) and the text editor tool (`text_editor_20250728`) are client-side: Claude returns a `tool_use` block, and the developer's code carries out the action wherever that code is running. If the handler executes on the shop's order server, the commands execute on the order server.

Any sandbox, meaning an isolated place where commands cannot touch the rest of the system, is the developer's to host. For the bash tool, a container or a virtual machine serves that purpose. The shop's handler would send each command into its own container and return the output to Claude as a `tool_result`.